**We pass PDF links to the Claude API today and are porting to Amazon Bedrock. Will that carry over?**

No. PDF support is stable on Amazon Bedrock, including Amazon Bedrock (bedrock-runtime), but only base64 sources are accepted there. The source is the part of a `document` content block that supplies the PDF: a URL, base64-encoded data, or a Files API `file_id`. On Bedrock you need to encode the file and send the data inside the request.

Claude Models on Google Cloud (Google managed) has the same base64-only rule. The Claude API, Claude Platform on AWS, and Claude Models on Google Cloud (Anthropic managed) are also stable, and they list no source restriction. Note that Claude Platform on AWS and Amazon Bedrock are separate entries with different rules.